`chronograph-look-through-exposure-scan` is a component of the Chronograph LP plugin in the Claude marketplace. It aggregates the look-through portfolio exposure of an LP (limited partner, or investor), meaning the underlying exposure across the LP's funds. The aggregation is done by company, sector, geography, vintage, strategy and currency. It also surfaces concentration, and it uses the Chronograph top-exposures tool.